"A name on an account is not always an owner" is one of the account-only systems rules in Anthropic's Claude for Financial Advisors plugin, which cover systems such as custodians that record accounts rather than households. The rule points out that owner records can list people who have authority over an account without owning it. It gives two examples: an agent under a power of attorney and a view-only contact. A search by name finds these people too.